Retried webhooks must not be handled twice, yet a retry that follows a failed attempt must still go through or the agent's reply is lost. The Slack bridge for Claude Managed Agents in anthropics/claude-quickstarts meets both needs by deduplicating on each sender's id and by recording an Anthropic event as handled only after handling completes. For Slack, the repeated value is `event_id` inside the body. For Anthropic, it is the top-level `event.id`, which stays the same across retries of a failed delivery.